When a Model Context Protocol (MCP) client needs to keep hearing from a server over time, a one-off request is not enough. Specification version 2026-07-28 provides a long-lived stream for this purpose, carrying notifications in the server-to-client direction. It remains open and goes on delivering them until the client cancels, unless a server teardown or a transport closure ends it first. The client opens such a stream with the `subscriptions/listen` request.